"AI-generated citations are sometimes fabricated or misquoted," warns a note placed at the close of a privacy gap analysis. It tells the reader that an AI model produced the citations, that none has been verified against a primary source, and that each should be checked in Westlaw, the firm's research platform or the issuing authority's website, beginning with those tagged `verify`. This citation-verification note is required by the reg-gap-analysis skill in the privacy-legal plugin of Anthropic's claude-for-legal repository.